What kind of issue is this, how urgent is it, and what expertise does it need? Questions like these can be turned into predefined categories, and Claude can then read a support ticket's content and decide which category applies. Using Claude this way is called ticket routing, and it belongs to the general family of classification tasks.